To find out how well Claude can perform a task at its best, a developer needs to engineer the prompt without limiting the choice of model or constraining the prompt. Optimizing for speed too early might hide that top level of performance. For this reason Anthropic's advice for the Claude API puts the steps in a fixed order: a well-working prompt comes first, and latency reduction strategies, which cut response time, come afterward.